**`roles/iam.principalAccessBoundaryAdmin` and `roles/iam.principalAccessBoundaryUser`**

`roles/iam.principalAccessBoundaryAdmin` and `roles/iam.principalAccessBoundaryUser` are the Google Cloud roles involved in placing a Principal Access Boundary policy, an optional policy that limits reach outside your organization, on Claude Tag's Google Cloud identity. The admin role, held on the organization, is needed to create the policy. The user role, also held on the organization, is needed to bind the policy, and it isn't enough alone: binding also requires a role for the principal set that the policy is bound to.